The hooks README in the GitHub repository anthropics/claude-code-playground, found at `claude-code/hooks/README.md`, listed one item under the heading "Coming soon". That item was a Claude Code hook setup that reads a user's `CLAUDE.md` file and points out rules in it that would be more reliable as hooks. The README presented this setup as planned, not as something already available in the directory.